**The visual-polish prompt: placement and cost**

The visual-polish prompt for Claude Opus 5.6 is four words long and belongs in the `user` message that requests the work:

```text
Make visuals look better.
```

It counters the model's habit of keeping artifacts, webpages, 3D scenes and similar visual work simple unless more is requested. Most visuals improved with it in Anthropic's testing, and illustrations and graphics benefited especially. The price was about 15–40 percent more output tokens, along with requests that took considerably longer.